Business development representatives (BDRs) at Cyera, a cybersecurity company with about 1,500 employees, used Claude for sales outreach in two steps, according to Anthropic's Cyera case study. First they built targeted prospect lists for upcoming events and for webinar follow-ups. Then they drafted their outreach with a skill built from the company's top-performing BDRs. The resulting intros "memorialize the best work from the best BDRs," and they reached Gmail in minutes instead of hours.